**Tax and customer payment tools in the Zoho Books plugin**

The Zoho Books plugin in the Claude marketplace has two tax tools and two customer payment tools:

```
list_taxes
update_tax
get_customer_payment
delete_customer_payment
```

The tax tools are named for list and update operations, and the customer payment tools for get and delete operations. The plugin connects MCP (Model Context Protocol) to Zoho Books for automated billing and finance workflows. Its listing notes that Anthropic cannot verify that the tools will work as intended.